**`anthropic-workspace-id` on the AWS route for telemetry updates**

The `anthropic-workspace-id` header carries a workspace ID in the Claude Platform on AWS example for Update a Telemetry Destination. Its value is read from the `ANTHROPIC_AWS_WORKSPACE_ID` variable:

```bash
-H "anthropic-workspace-id: $ANTHROPIC_AWS_WORKSPACE_ID"
```

Of the three curl examples for `POST /v1/organizations/telemetry_destinations/{destination_id}`, only the AWS one includes this header. The direct Claude API version and the Google Cloud (Anthropic managed) version leave it out.